Before a hackathon, Marcus, an IT administrator, is preparing laptops for a team that plans to build a workplace chat bot. He needs a list of what to install and which logins to arrange.

The team will use the Slack × Claude Managed Agents quickstart (`managed-agents/slack` in anthropics/claude-quickstarts), which answers Slack @mentions with an agent that Anthropic runs. It has five requirements:

- Bun, since the bridge is a Bun server.
- The `ant` CLI 2.0 or later.
- A public HTTPS tunnel such as ngrok.
- `@anthropic-ai/sdk` ≥ 1.0.0.
- Anthropic auth, either through a one-time `ant auth login` or with an API key from platform.claude.com.

Marcus installs the CLI on each machine with this command:

```bash
brew install anthropics/tap/ant
```

Each participant can then log in once or use an API key.